Fatima is about to commit her three-person team to a new AI feature and would like to learn from other builders' early mistakes before making her own. Anthropic's on-demand webinar "Building Products on Claude Opus 4.6 — A Customer Success Story with Shortcut and Hex" has a part on what Anthropic calls "honest lessons learned." Shortcut and Hex describe what surprised them about building on Claude Opus 4.6, what didn't work at first, and which decisions unlocked the most value from the model. The session also includes a Q&A with the practitioners: the two product builders, Nico Christie of Shortcut and Olivia Koshy of Hex, and Carly Ryan of Anthropic's Applied AI team, all described as working with Opus 4.6 every day.